A grants officer built a Claude plugin, a group of files that teaches Claude a specific job, to review each funding round. It works on small rounds. On large ones the task regularly hits context limits, because Claude is processing dozens of applications plus data from several tools in one pass.

This symptom is a signal to consider sub-agents, which are specialized helpers inside a plugin, each with its own focus and a fresh context window. They suit two cases: a workflow that pulls from several tools at once, and a long-running task that regularly hits context limits from processing too much in a single pass. Sub-agents let Claude split the work across separate context windows. The officer can tell Claude about the problem, let it update the plugin, and save the plugin again. Plugins are available on all paid Claude plans.